A senior associate is taking over a colleague's engagement and needs to learn quickly who is involved and what is unusual about it. If the colleague used Anthropic's claude-for-legal product-legal plugin, the answers are in `matter.md`, the summary file that the matter-workspace skill has Claude write at intake. Its template has six sections:

- **Parties** names the client and the counterparty or counterparties.
- **Matter type** gives the category with a one-line rationale.
- **Key facts** runs 2–5 sentences on what the matter is about, who the stakeholders are, what's at stake, and what makes it different from the default playbook.
- **Matter-specific overrides** lists deviations from the practice-level playbook.
- **Related matters** gives each connected matter's slug, its short name, with one line on why it is related.
- **Notes on confidentiality** comes last.

The file is at `matters/<slug>/matter.md`.